Sending a first message in Claude Code or Claude Cowork was the action that earned an eligible user $1,000 in usage credits under an offer Anthropic announced on June 2, 2026. The user had to be on a usage-based Claude Enterprise plan. Anyone who had previously used Claude Code or Claude Cowork on a Claude Enterprise plan did not qualify, since earlier use of either product ruled it out. Anthropic called the offer Claude Enterprise per-seat activation credits.